Weeks after a test run, the developer of a board-game rules checker finds that the full transcript is still there. He had used an agent to rewrite rule booklets until they passed a checklist, and he assumed that the conversation would vanish when the work ended.

He is using outcomes in Claude Managed Agents (beta), and this behavior is expected. A session is a stateful resource: its transcript persists until you delete it. To be rid of old test transcripts, he has to delete them himself.

Relatedly, outcomes in Managed Agents are not eligible for zero data retention, abbreviated ZDR. One exception exists, namely self-hosted Managed Agents under Legacy ZDR. Outside that arrangement, a session that works toward an outcome has no ZDR eligibility.